The web server inside a makerspace's laser-cutter reservation kiosk is hand-built, with a cryptography library and no login framework. Its author wants members to log in with Claude accounts, but nothing in his stack knows which key to check a token against.

Sign in with Claude, in beta, supports verifying the ID token's signature by hand, and that approach is meant for apps where no library selects the key. The work begins with fetching the keys from the `jwks_uri` in the discovery document. He then checks the header's `alg` against the **ID token signing algorithm** in the Claude Console and selects the key whose `kid` and `alg` match the header, fetching again once if none matches and rejecting the token if none does then. The last step verifies the signature with that key, using the cryptography library for his language. Checking the token's claims follows.